**Q: Zoom plugin, S2S backend automation: is webhooks one of the required skills?**

No. The Zoom plugin's guide "Backend Automation with Server-to-Server OAuth," in the anthropics/knowledge-work-plugins repository, requires two skills. The first is oauth, marked as the primary skill, which handles Server-to-Server (S2S) OAuth token management and token caching. The second is zoom-rest-api, which covers the account management and reporting endpoints.

The webhooks skill does appear in the guide, in its closing list of skills used, where it is described as providing real-time event notifications. It is absent from the list of required skills, which holds only oauth and zoom-rest-api.